**How does my reply get to the right subagent?**

*A subagent's tool request showed up on my Claude Managed Agents session stream with a `session_thread_id`. Surely I must pass that ID back so the answer lands in the right thread?*

You don't send it back. In Managed Agents (beta) multiagent sessions, subagent requests are cross-posted to the primary thread, and the server routes your reply by the ID of the tool call. For an approval, send `user.tool_confirmation` with `tool_use_id`. For a custom tool's output, send `user.custom_tool_result` with `custom_tool_use_id`. An approval in the Python SDK, where `event` is the tool-use event, looks like this:

```python
client.beta.sessions.events.send(session.id, events=[
    {"type": "user.tool_confirmation", "tool_use_id": event.id, "result": "allow"},
])
```

The `session_thread_id` on the incoming event identifies where the request came from.